**Round-0 diagnostic: where its data comes from**

The round-0 diagnostic, which profiles a Claude workload at the start of an eval-driven cost-reduction search, draws on two kinds of data. Output-token share and turns per task come from the transcripts of the baseline repeats, the repeated eval runs already made to establish the noise bar (the eval's run-to-run variation). Effort sensitivity needs new runs: one or two cheap cells, each a model and effort pairing, run on the old model at a different effort.